Suppose an administrator adds a domain entry to a Claude Tag Bundle to block a host, either in claude.ai or through the Claude Tag API (beta, Claude Enterprise organizations only). While the Compliance API is on, the Activity Feed records `ccr_agent_proxy_rule_created` for the new entry. The word "block" isn't the value to match in that event, because a blocking entry has its `action` field set to `deny`. A later `ccr_agent_proxy_rule_updated` event marks a block entry with the same value.